An HR business partner supporting a company's legal team has just finished interviewing a warehouse supervisor about a matter that is already under investigation. He has the Employment Counsel plugin (employment-legal) from Anthropic's anthropics/claude-for-legal repository and wonders whether this is the right moment to run one of its skills, and which one.

It is the moment for `investigation-add`. The skill's description says: "Use when new evidence, interview notes, or document productions come in for an open investigation." His interview notes are one of those three triggers. A newly found piece of evidence or a batch of produced documents would call for the same skill. The condition in every case is that the investigation is open, because the skill adds to an existing investigation log. He types `/employment-legal:investigation-add`, gives the matter name, and pastes the notes.